Before a product launch, the operator of a forum-moderation bot compares a homemade request counter against the backup model's per-minute allowance. The counter adds one for each handoff to the backup model, which can undercount.

The bot sends fast mode requests (`speed: "fast"`) through server-side fallback on the Claude API, which tries another model after a refusal. One case counts double: a fallback attempt that is refused at fast speed and then runs at standard speed counts as two requests against that model's requests-per-minute limit.

Suppose 30 handoffs in one minute take that path. They use 60 of the fallback model's requests for that minute, not 30. The operator should size headroom for the doubled figure. Another option is to name the fallback model and set `"speed": "standard"` on its entry, so the attempt runs at standard speed.